**A build breaks after a second `using` line is added**

Suppose a C# class that calls `client.Messages.*` gains a beta Claude API call, and its header now looks like this:

```csharp
using Anthropic.Models.Messages;
using Anthropic.Models.Beta.Messages;   // MessageCreateParams is now ambiguous
```

Names that carry no `Beta` prefix can no longer be resolved, and the build fails with CS0104. In the Anthropic C# SDK the least risky repair is deleting the first line so that only the Beta import remains. If the older calls must stay in this file, replace that line with `using NonBeta = Anthropic.Models.Messages;` and write `NonBeta.MessageCreateParams` for them, leaving plain `MessageCreateParams` for the beta request.